A newly appointed board member sees a budget line for paying people, and software, to break into the company's own applications. She asks why a business would attack itself.

The practice is called offensive testing. Anthropic's May 21, 2026 article on partners using Claude Opus for cybersecurity defines it as attacking your own systems the way an adversary would, so that you find the exploitable paths first. The point is the order of discovery: defenders learn which paths can be exploited before a real attacker does.

Anthropic listed three partner offerings built on Claude Opus under continuous offensive testing at production scale: Wiz Red Agent, Palo Alto Networks' Unit 42 Frontier AI Defense, and CrowdStrike's Frontier AI Readiness and Resilience Service. The budget line she questioned pays for this kind of work.